The span named `anthropic.environment.work` appears once per work item in the OpenTelemetry trace of a Claude Managed Agents (beta) self-hosted sandbox, and the tool spans for that work item sit beneath it. The SDK environment worker (Python, TypeScript, Go) emits these spans in its own process. Nothing is emitted until two conditions hold: a tracer provider is registered in the worker's process, and the sandbox can reach your tracing backend. The API does not supply tool spans for tools that your sandbox runs.